Seven data-sanity checks come ahead of any drift or tax calculation on a household's holdings and performance data in Claude for Financial Advisors. Five of the seven are the temporal, magnitude, aggregation, reconciliation and completeness checks. They cover a single household's data, and the component of this Claude Cowork plugin that carries them out is named holdings-sanity.